**We're designing a job that rewrites long manuals with Claude Haiku 5.5, and a single response might reach 250k tokens. Which API should the design be built on?**

Build it on the Message Batches API. There, Claude Haiku 5.5 (`claude-haiku-5-5`) supports up to 300k output tokens, provided you send this beta header:

```
output-300k-2026-03-24
```

Both pieces are required: the batch route and the header. The synchronous Messages API caps Claude Haiku 5.5 at 128K output tokens, which is too small for a 250k-token rewrite. Note that the 300k limit is a beta capability. Batch processing also changes the cost, since the Batch API gives a 50% discount on input and output for this model.